An in-house lawyer at a publishing group uses Theta Lake when she looks into workplace communications. Exchanges between employees and Claude Enterprise fall outside that view, so she asks colleagues for screenshots whenever a question comes up.

Theta Lake has an integration with the Claude Compliance API, the interface that lets outside platforms monitor Claude activity. It treats interactions among people, AI, and AI agents as a new class of communications. Security, compliance, and legal teams can apply Theta Lake's Investigation, Analytics, and Regulatory Compliance capabilities to how Claude is being used.

She cannot switch it on alone. In a Claude Enterprise organization, only the Primary Owner can enable the Compliance API, from Organization settings > API. An Owner or the Primary Owner then creates an access key with "+Create key", and the Theta Lake setup guide describes the connection.